Scrambled characters kept appearing whenever Diego, a bootcamp student, ran Claude Code in the terminal panel built into Cursor. He had taken to resizing the panel in the hope that the text would redraw cleanly.

The command for this symptom is `/terminal-setup`, typed inside Claude Code. Version 2.1.157, released May 29, 2026, changed it to disable GPU acceleration in the integrated terminals of VS Code, Cursor, and Windsurf, in order to prevent garbled-text rendering.

```
/terminal-setup
```

Two later releases touched the same area. Version 2.1.161 (June 2, 2026) added a VS Code tip suggesting that users disable terminal GPU acceleration, or run `/terminal-setup`, to fix garbled glyphs. Version 2.1.162 (June 3, 2026) renamed Windsurf to Devin Desktop in `/terminal-setup`, following the editor's rebrand.